Reading a flagged message is an exception to the Compliance API's key-based access. The API has two kinds of key, the Console Admin API key (`sk-ant-admin01-...`) and the Compliance Access Key (`sk-ant-api01-...`), but a developer who needs to see a flagged message sets the key aside and authenticates with an access token instead.